Claude Code's `claude plugin validate` command checks only that a plugin's files are well-formed:

```bash
claude plugin validate ./your-plugin
```

It doesn't check the requirements of the Claude plugin directory, such as whether the plugin has a README and a license or whether its name is taken. Those requirements are checked by the **Validate** button in the directory's developer portal at claude.ai/directory/manage.